**Q: I only want the GitHub App installed. Last time I tried `/install-github-app` in Claude Code, it also walked me through a workflow and secrets. Do I still have to do all that?**

You don't. Claude Code 2.1.187 (June 23, 2026) improved `/install-github-app` by making the GitHub Actions workflow setup optional. You can install just the GitHub App and skip the workflow and secret steps. Run the same command as before:

```
/install-github-app
```

The workflow setup became optional rather than being removed, so people who do want GitHub Actions configured can still complete those steps. If the command gives you no way to skip them, run `claude --version` and check that you are on 2.1.187 or later.